# One pull request, four pushes: a Claude Approvals walkthrough

A repository enforces a Claude Approvals policy (`.claude/approvals.yml`) whose single rule matches `"**"` and currently says `approves`. Dana has approved a pull request, and Claude has approved it too. The author keeps pushing.

**Push 1 leaves the diff's text as Dana saw it.** Her approval can still count as long as GitHub hasn't dismissed it. Claude's approval is handled separately: Approvals normally requests that GitHub dismiss it while evaluating the push, and Claude approves the new commit only when the **Claude Approvals** check passes once more.

**Push 2 rewrites a function.** The diff's text now differs from the approved version, so Dana's approval can stop counting. A `reuse` key in the policy is the way to retain some earlier approvals.

**Push 3 edits `CODEOWNERS`.** This is a *protected file*, one that governs review and whose edits can weaken scrutiny of later pull requests. The built-in list comprises any file named `CODEOWNERS`, all policy files, the contents of `.claude/classifiers/`, the root `REVIEW.md`, `.gitmodules`, `.gitattributes`, symlinks, and submodule pointers. Claude's approval remains possible here, because it requires that a rule applies to the file, which the `"**"` rule can satisfy, and that every applying rule says `approves`. A second applying rule that said `comments` would rule it out.

**Push 4 edits `.gitattributes`.** Claude will not approve this pull request, and no rule changes that. The outcome would be the same had the push changed a symlink or a submodule pointer.